**Tool calls spread over several responses of one Claude turn**

A turn that paused and was resumed consists of more than one response, and tool calls can sit in the earlier ones as well as in the latest. For that reason the latest response's `content` joins the turn's `assistant` message before client tools are dealt with for the entire turn. In Resumable Messages, a Claude API beta, this procedure applies when no `available` token is present and `stop_reason` is `tool_use`.